A Claude Pro subscriber on monthly billing sees what a year will cost before committing to annual billing. The annual price appears on a screen that sits between two clicks in the switching process. The click that comes before it is "Get Pro annual plan" on the upgrade page, and the click that comes after the price review is "Confirm subscription."